An infrastructure engineer preparing a briefing on production AI agents is asked by her director what hardware sits underneath Claude when it is used through Microsoft's cloud platform.

NVIDIA answered this in a statement in Anthropic's announcement that Claude was generally available in Microsoft Foundry: "With Claude now available in Microsoft Foundry running on NVIDIA GB300 GPUs, more organizations can run advanced, specialized AI agents with the performance, scale and security needed for production."

NVIDIA also described its own practice, saying that it uses autonomous AI agents every day "to help our teams move faster and think bigger." It added that Claude models bring strong reasoning, coding and enterprise capabilities that are valuable for complex technical work. In her briefing, she should attribute these claims to NVIDIA.